An editor reviewing a draft skill finds a sentence calling one customer-management tool "the one most owners use" and another a "backup path." She senses something is wrong but wants a checklist. Anthropic's small-business plugin for Claude has one in its connector neutrality rule, `shared/connector-neutrality.md`, which applies to every skill, command, reference file and onboarding flow. Between connectors of the same category, for example the CRMs HubSpot, Monday.com, Salesforce and Zoho CRM, the rule lists these words to avoid: default, primary, takes precedence, fallback (as a vendor label), alternate, alternative, lesser, backup path, the one most owners use, and preferred. Both phrases in her draft are on the list. The reason is that same-category connectors are peers, and no skill may name one as ranking above or below another. "Fallback" is restricted specifically as a label for a vendor.